Sensitivity label blocking (beta, Claude Enterprise plans) treats a parent Microsoft Purview label and its sublabels as separate entries. Blocking the parent leaves the sublabels unblocked, so each one must be selected, and sublabels created later aren't blocked automatically. Only labels from the connected Microsoft Entra tenant work. Content labeled by another tenant carries that tenant's labels, which the organization's list doesn't match.